# Design note: opening a Claude Code artifact versus having Claude read it

A Claude Code artifact is a live page on claude.ai, available on Pro, Max, Ultra, Team, and Enterprise plans. Workflows that pass artifacts between teams or companies need to account for two separate sets of rules, one for people opening a link and one for Claude reading it through the Artifact tool.

**People opening a link.** A publicly shared artifact can be opened by anyone on the internet, with no claude.ai sign-in. On Team and Enterprise plans, an Owner controls public sharing.

**Claude reading another organization's public artifact.** A public link doesn't remove the approval step. The Artifact tool asks you first, and it does so even in auto mode, where a classifier otherwise reviews actions. The tool can read such artifacts only while feature-flag fetching is on.

**Consequence for sessions that can't prompt.** Where Claude Code has no way to ask, such as in `bypassPermissions` mode, the tool can't read another organization's public artifact unless you approved it in this conversation. A workflow that expects `bypassPermissions` to get past this check on an unapproved page won't be able to read it with the Artifact tool.

**Claude reading a colleague's artifact.** In plan mode, Claude Code asks before the Artifact tool reads an artifact made by someone else in your organization. This is in addition to any prompt that your permission mode or rules call for.

**Reads through WebFetch.** If Claude fetches the artifact with WebFetch, WebFetch's own prompting rules still apply.